Four sentences is the upper bound for a paragraph in a knowledge base article, with 2-4 given as the maximum range. Sections are constrained too: one idea apiece, so any that ends up covering two topics should be divided. Both rules appear among the formatting standards of `/kb-article`, the article-drafting skill in Anthropic's customer-support plugin.